**Timestamp and actor fields on a federation issuer**

`created_at`, `updated_at` and `archived_at` each appear with a matching actor ID field on the issuer in the example response of the Claude API's List Federation Issuers endpoint (`GET /v1/organizations/federation_issuers`). The matching fields are `created_by_actor_id`, `updated_by_actor_id` and `archived_by_actor_id`. This excerpt shows those six fields with their sample values:

```json
{
  "archived_at": "2019-12-27T18:11:19.117Z",
  "archived_by_actor_id": "archived_by_actor_id",
  "created_at": "2024-10-30T23:58:27.427722Z",
  "created_by_actor_id": "created_by_actor_id",
  "updated_at": "2024-10-30T23:58:27.427722Z",
  "updated_by_actor_id": "updated_by_actor_id"
}
```